**Could I turn on production traffic first and sort out the EFS bucket selection the same afternoon?**

Reverse that order if the traffic's data must be stored in your bucket. With Enterprise Frontier Safeguards (EFS, in beta) customer-owned storage, neither selecting the bucket for a workspace in the Claude Console nor attaching it through the Admin API takes effect right away. The selection therefore belongs before the workspace carries traffic that you need stored in the bucket.

During the delay after an attach, Sealed Safety Data from a workspace that had no safety data bucket might go to Anthropic-managed storage instead of your S3 bucket. Keep to test requests with no sensitive data until 10 minutes after the first new object arrives under `slab/` or `safeguards-data/slab/`. If another workspace already sends data to the bucket, ask your Anthropic account team first.